HTTP status 400 is the status that accompanies the only endpoint-specific error of `GET /v1/organizations/connectors`, the Claude API call that lists an organization's Connectors (remote MCP servers added for its members). Beyond the general HTTP errors that any method can return, a client has a single dedicated code to handle there, and its name is `too_many_connectors`. This applies to the beta Connectors API, which serves Claude Enterprise organizations and excludes both Claude Console organizations and those with HIPAA readiness enabled.